An engineering manager at an online retailer wants Claude to work on the storefront her team is building, which runs on local dev servers, and not on outside websites. Developers should still be able to look things up themselves in the Browser pane of the Claude desktop app.

The `browserExternalPageTools` managed setting draws this line. It stops Claude from using its tools to read or act on external pages in the Browser pane. People can still open external sites, and local dev server previews in the Code tab keep working with Claude's tools. Her administrator adds it to `managed-settings.json`:

```json
{
  "browserExternalPageTools": "disabled"
}
```

The desktop app reads this key, and the terminal CLI ignores it. In the desktop app's Cowork and chat the effect is wider: Claude can't use its tools on pages in the built-in browser, including localhost pages.